Suppose a reporting workflow includes a step that pulls fresh figures from a third-party web service. Packaged as a Skill and run through the Claude API, that step cannot complete, since both internet access and calls to external APIs are off limits in that environment. This is the no-network-access constraint on Agent Skills, Claude's modular packages of instructions and resources. It is specific to the surface: Claude Code grants Skills full network access, and claude.ai grants an amount that depends on user or admin settings.